What stops a stuck design step from holding a GPU all weekend, and where is its log if it gets killed? A platform administrator asks this before approving a team's request. The "Bounded jobs only" rule in the cluster guide for Binder Gauntlet, from Anthropic's anthropics/life-sciences repository, sets requirements for every Kubernetes Job that the Claude Code session submits. Each Job has `backoffLimit: 0`, an `activeDeadlineSeconds`, and CPU, memory and GPU limits. It sets `automountServiceAccountToken: false`, mounts no secrets and uses no network. Its command tees its own output to `/work/logs/` on the shared work volume, so the log survives when the deadline kills the Job. On Slurm, each batch script carries `--time` and writes its log to the shared folder.